**Comparing user profile requirements on Amazon Bedrock, Vertex AI and Microsoft Foundry**

End-customer attribution means registering each customer of a platform, gateway or reseller as a user profile and sending that profile's ID with the customer's Claude requests. The registration endpoints, `/v1/user_profiles`, are missing from all three cloud platforms compared here. Attribution remains possible on each through the same pattern: create the profile elsewhere, link the cloud account to the organization that holds it, and only then send the ID. The details differ by platform.

| | Amazon Bedrock | Vertex AI | Microsoft Foundry |
| --- | --- | --- | --- |
| Where to create profiles | Claude API organization, or one on Claude Platform on AWS | Claude API organization, or one on Claude Platform on AWS | Claude API organization |
| What to link | Your AWS account | Your Google Cloud project | The organization that holds your Foundry resource |
| Caveat | Only some models and endpoints take the ID; success doesn't confirm a match | Success doesn't confirm a match | Only deployments hosted on Anthropic |

On Bedrock, the ID is also carried differently. It goes in a top-level `user_profile_id` body field instead of the `anthropic-user-profile-id` header, and sending it to a model or endpoint that doesn't take it can return a 400. Even when Bedrock answers successfully, the ID may not correspond to any profile.

Vertex AI ties attribution to a Google Cloud project, which must be linked before the first ID goes out. As with Bedrock, a good response is not a check on the ID.

Foundry is the narrowest case in two respects. The profiles belong in a Claude API organization, and the feature applies only where the deployment is hosted on Anthropic. The thing being linked is the organization that holds the Foundry resource.